An agent's saved memory can come to hold the same note more than once, along with notes that are out of date. In Claude Managed Agents, duplicates get merged and stale entries get replaced during a reorganization of the memory store. The feature that carries out this reorganization is dreaming, which Anthropic announced in research preview on May 6, 2026.